**Q: Why can Claude Code get things done on my project when the AI assistants I've used before only wrote replies?**

The difference is tools, which are the backbone of how agents work. Most AI assistants simply take text in and send text out, so their contribution ends with the written answer. Claude Code has tools, which are capabilities it can execute, such as reading a file or searching the web. They let it determine when to execute code in order to get closer to completing a task. With tools available, Claude Code can act on your request itself, for example by editing a file or running a command, subject to the permission mode you are using.